Jonah, a contractor helping a media company, builds the container for their Claude Code sign-in service on his own laptop and pushes it. At deploy time Google Cloud refuses it with `Container manifest type … must support amd64/linux`.

This error on the Claude apps gateway image has two possible causes. The image may have been built on a non-amd64 host, or Docker's buildx may have emitted an OCI image index. One fix addresses both, and it is a pair of build flags:

```bash
--platform=linux/amd64 --provenance=false
```

Jonah rebuilds the gateway image with both flags, pushes it to the Artifact Registry repository that holds the gateway image, and deploys again. His colleague on an amd64 workstation should build with the same pair, because the OCI image index from buildx is a separate cause of the same deploy error.